**An advice panel that sometimes closes empty**

A recipe-development app shows the guidance its agent receives from a second model. The client stops listening once the consulting thread ends, and now and then the panel stays blank.

The bug is an ordering assumption. In Claude Managed Agents (beta), each consultation of the advisor, a model that the primary thread asks for guidance mid-turn, runs in a thread named `anthropic.advisor`. The advice arrives as `agent.thread_message_received`. It typically precedes `session.thread_status_idle` and `session.thread_status_terminated`, but that order isn't guaranteed. Those two events don't prove the advice has been delivered.

The client should fill the panel when `agent.thread_message_received` appears with `from_agent_name` equal to `anthropic.advisor`, and keep reading the stream after the thread terminates. It shouldn't wait indefinitely either, because a session-level `user.interrupt` ends a consultation with no advice. Advisor models are unavailable on Amazon Bedrock.